An operations lead at a freight company inherits a pile of stored logins with labels like "test2" and "new one". He wants to tidy the names and add tags, and he wonders whether each edit forces him to resend the secrets.

It doesn't. In the Claude API (beta), Update a Credential (`POST /v1/vaults/{vault_id}/credentials/{credential_id}`) edits a credential stored in a vault, and all three of its body parameters are optional:

- `auth` carries new authentication settings. Its `type` must match the credential's current type.
- `display_name` is a human-readable name of 1 to 255 characters.
- `metadata` is a patch of string key-value pairs.

For a rename and a tag, he omits `auth` and sends only the other two:

```json
{
  "display_name": "Dispatch system login",
  "metadata": {"environment": "production"}
}
```